An internal dashboard that shows engineers what Claude Opus 5.5 supports could be filled in by hand, or it could fetch the details itself. Claude Platform provides a programmatic way to query the limits and capabilities of Claude Opus 5.5, whose Claude API model ID is `claude-opus-5-5`. The interface for that lookup is the Models API.